If you want Claude to follow your team's weekly report process whenever that task comes up, the plugin component that does it is a skill. If Claude needs to reach an outside tool or data source, the component is an MCP connector. Chat, Cowork and Claude Code all support these two, along with commands, with one limit: chat can't use a local connector, the kind that runs a program on a machine.